**Reading oracle and null baseline results**

An oracle run tests an eval with known-good input, such as the reference answers, and a null baseline run tests it with known-bad input, such as empty output. Each points to a specific fault in an eval of a Claude API application. If the oracle doesn't pass, the harness or the grader is broken. If the null baseline doesn't fail, the grader, which turns outputs into scores, is too lenient.